# Sample answers for a security review of self-hosted Claude Managed Agents

These answers describe a deployment in which the organization runs the server, its database, and the sandboxes. The inference provider is the service that answers the server's model calls, and the default is the Claude API.

**Which retention terms cover prompts and model output on the Claude API?**
The data retention agreement and settings that the organization has with Anthropic apply. Anthropic's standard retention is described in its commercial data retention policy. If the organization has a legacy zero data retention (Legacy ZDR) arrangement, it covers these calls in the same way as other Messages API calls.

**Does the answer change with another provider?**
Yes.

- On Amazon Bedrock or Claude Models on Google Cloud (Google managed), the agreement with that cloud provider applies, including its data retention terms.
- On Microsoft Foundry, Anthropic's data use terms apply to the calls under both hosting options, and Microsoft's terms also apply to the use of Foundry.
- Through a model gateway, the terms depend on the provider that the gateway sends the calls to.

**Are there exceptions by model?**
Some models have their own data retention requirement, and it applies wherever the model is offered. Anthropic's data retention guide lists those models and explains what the requirement means for Legacy ZDR.

**Where does the server log go?**
The server writes it to standard error, where Docker, Kubernetes, or a service manager collects it. If `OTEL_LOGS_EXPORTER` is set to `otlp`, the server also sends log lines to the organization's OpenTelemetry collector.

**Can those log lines identify people?**
They can, so the review should count the collector among the systems that receive such information.